`completion/complete` in the Model Context Protocol (MCP), version 2026-07-28, can complete one prompt argument in light of another that is already resolved. In the params below, `ref` names the `code_review` prompt, `argument` asks for matches to `fla` for `framework`, and `context.arguments` reports that `language` is already `python`. The required `_meta` accompanies them.

```json
{
  "_meta": {
    "io.modelcontextprotocol/protocolVersion": "2026-07-28",
    "io.modelcontextprotocol/clientInfo": { "name": "ExampleClient", "version": "1.0.0" },
    "io.modelcontextprotocol/clientCapabilities": {}
  },
  "ref": { "type": "ref/prompt", "name": "code_review" },
  "argument": { "name": "framework", "value": "fla" },
  "context": { "arguments": { "language": "python" } }
}
```